# Troubleshooting: a managed credential mask in Claude Code acts like a block

**Symptom.** An administrator deployed a `mask` entry under `sandbox.credentials.files` in Claude Code managed settings. Claude Code shows a warning, and sandboxed commands on Linux cannot read the file at all, though they should see a placeholder version.

```json
{
  "path": "~/.config/gh/hosts.yml",
  "mode": "mask",
  "extract": "oauth_token:\\s*\\S+"
}
```

**Cause.** The `extract` field must be a regular expression with at least one capturing group, because Claude Code masks only the text that group 1 captures in each match. This pattern has no group, so the entry fails validation. A managed entry in `files` or `envVars` that fails validation, yet still has a valid `path` or `name` and a `mode` of `mask` or `deny`, is degraded to `deny` until it is fixed.

**Fix.** Wrap the secret in parentheses: `"oauth_token:\\s*(\\S+)"`. Removing `extract` is also valid, but an entry with neither `extract` nor `decode` replaces the entire file content with one sentinel, so the file loses the structure that `extract` preserves.

**Side effects while degraded.** The degraded `files` entry locks `filesystem.disabled` just as an explicit `deny` entry does. It is not enforced if managed settings turn filesystem isolation off. A separate rule touches the same key: when managed settings set `sandbox.credentials.preset` to `"standard"`, only managed settings can turn on `filesystem.disabled`.

**A different failure.** An entry with an unknown `mode`, or with an invalid `path` or `name`, is stripped, not degraded. Claude Code warns in both cases, and the remaining valid entries are still enforced.